Dmitri, a release manager, is having Claude update a long list of GitHub issues and is tired of approving the same action again and again. His company's Claude Desktop, a third-party (3P) deployment, has no `toolPolicy` rules for the built-in GitHub server.

In Claude Desktop 19.28495.1 or later, the approval prompt for a built-in write tool in a task or chat can offer **Allow for this task**. Choosing it covers that one tool until Dmitri archives or deletes the task or quits Claude Desktop. Version 20.24353.0 or later stretches this: the approval can still apply after he quits and reopens the app, for up to four hours after he gave it. That carry-over doesn't happen when `mcpPersistentAlwaysAllowEnabled` is `false`.